**Permission-gating hooks and Claude Code's memory cap**

A permission-gating hook in Claude Code is a hook that can block an action or change its outcome. Such hooks always stay outside the tool memory cap that `CLAUDE_CODE_TOOL_MEMORY_LIMIT` sets on Linux and WSL, and so does any MCP server they call. The exemption holds whatever you list in `CLAUDE_CODE_TOOL_MEMORY_CGROUP_EXCLUDE` (v2.1.246 or later), including `none`, which caps every process kind. The reason is that a kernel kill of such a hook must not let through the action it was blocking.